**Quick way to tell from the URL whether an Okta token endpoint is usable for Claude API federation?**

Look for an authorization server ID after `/oauth2/`. If the path is just `/oauth2/v1/token`, you are talking to the Okta org authorization server. Okta publishes no signing keys for tokens that this server issues directly, so external parties cannot validate them, and they cannot be used for Workload Identity Federation, the exchange of an Okta JWT for a short-lived Anthropic token.

The token has to come from a custom authorization server, whose issuer URL has the form `https://<your-domain>.okta.com/oauth2/<auth-server-id>`. Okta's built-in `default` server, at `/oauth2/default`, counts as custom. Custom authorization servers require API Access Management to be enabled in your Okta organization.